Spend tracking on Claude Platform gained a newer option on October 29, 2026. Organizations on Claude Console and on Claude Enterprise could both get token usage and cost figures from it, though it was a beta and each call needed the `analytics-usage-cost-2026-08-24` beta header. Its name is the Usage and Cost Analytics API. The similarly named Usage and Cost API, without "Analytics", is the older one: Anthropic marked it legacy that same day and kept supporting it.